Receiving `session.status_idle` from a Claude Managed Agents session does not prove that the agent's turn is over. The event reports that the session is idle at that moment, and idleness can be transient. It occurs between parallel tool executions, while the session waits for the client to send a `user.tool_confirmation` (an allow or deny decision on a tool call), and while it awaits a `user.custom_tool_result` (the output of a custom tool that the client runs). A client should therefore never leave its event stream loop on this event type alone, and should read the event's `stop_reason` first.